**Q: Writing a pre-upload lint for new plugin versions. What should it check beyond what we check when creating a plugin?**

One extra thing: the manifest name. When you add a version through the Claude Enterprise Plugins API, the `name` in the uploaded manifest has to equal the `name` of the existing plugin. For a plugin named `sales-toolkit`, a manifest with any other `name` gets `400`, and the fix is to correct the manifest. Compare against the plugin's `name`, not its `display_name` ("Sales Toolkit").

Everything else carries over from plugin creation. The body uses the same `files[]` and `release_notes` fields, the same upload requirements apply, and breaking them returns `400`. Add a size check as well, because a request body over 200 MB is rejected with `413`.